A non-streaming Messages request with `max_tokens` greater than 21,333 is normally refused by the Anthropic TypeScript SDK, which estimates that it could take over 10 minutes and throws `AnthropicError`. Streaming is the recommended fix, and lowering `max_tokens` also works. If neither is possible, the refusal can be bypassed, because the long-request check is skipped whenever the client or the request specifies a `timeout`.

```typescript
const client = new Anthropic({
  timeout: 60 * 1000
});
```